A developer integrating Zoom's Meeting SDK into a macOS app has to deal with authentication, with how a meeting is joined or started, with a default or custom user interface, and with the controllers for in-meeting features. These topics make up the scope of one document in the partner-built Zoom plugin, a Claude plugin for planning, building and debugging Zoom integrations. That document is the Meeting SDK macOS Guide, found in the anthropics/knowledge-work-plugins repository on GitHub.